Okta answers a crossword publisher's Python clue-checker with a JSON body, and the developer is unsure what to pass along to Claude's client library: the whole body or one field of it.

One field, as a string. With Workload Identity Federation (WIF) on the Claude API, the Anthropic Python SDK takes a provider function that returns the Okta token:

```python
import os
import httpx2


def fetch_okta_token() -> str:
    response = httpx2.post(
        f"{os.environ['OKTA_ISSUER']}/v1/token",
        data={
            "grant_type": "client_credentials",
            "scope": "anthropic.access",
            "client_assertion_type": "urn:ietf:params:oauth:client-assertion-type:jwt-bearer",
            # Your own helper: an RFC 7523 JWT signed with the Okta app's private key
            "client_assertion": build_signed_client_assertion(),
        },
    )
    response.raise_for_status()
    return response.json()["access_token"]
```

The function posts with `httpx2.post(...)`, checks the status with `response.raise_for_status()`, and returns `response.json()["access_token"]`. Despite its name, that value is Okta's JSON Web Token (JWT), serving as the identity token. It gets exchanged for a separate Anthropic access token.